Passing the eval is not enough for a cheaper-looking cell to replace the incumbent late in a cost-reduction search for a Claude app: it must also come in under the incumbent's cost. A model-and-effort cell that does both moves on to the final confirm run. One that misses either condition leaves the incumbent in place. Exactly one cell gets this trial, with no return to the wider model × effort search. This binary test is the decision rule for the Step 4 re-probe.